**Picking exercises that match the job**

A practice manager designing a hands-on AI session struggled to choose exercises that staff would recognize as their own work. PwC's Claude Code training, as partner Ussama Baggili described it in Anthropic's customer Q&A, simulates a day in the life of three key tasks the firm does often. The first is responding to proposals. The second is producing functional and technical specs for the things the firm is going to build. The third is building applications or mobile applications. A coach plugin inside Claude Code walks participants through their first prompt. In PwC's session of about an hour, participants worked through these tasks in that order: draft proposal responses, then draft specs, then mobile apps.